**New here. What's the `speed` setting on a Managed Agents model, and do I have to send it each time I change models?**

`speed` lives inside the agent's `model` field in Claude Managed Agents (beta). The value `"fast"` runs the model in fast mode, which is billed at premium prices. If an update to a new model doesn't include `speed`, the value becomes `"standard"`, even if the agent was in fast mode before.

So send it whenever you want fast mode to survive a model change: add `"speed": "fast"` to the `model` object next to the new model's `id`. Do this only for a model that supports fast mode. A setting that the new model doesn't support makes the API return a 400 error, and the agent stays unchanged.